**Can I dodge the sampling-argument error by calling a different method?**

`messages.create(top_p=...)` blows up now that we're on the `anthropic` Python SDK 1.x. I figured `.parse()` or the beta namespace might still allow it.

**Answer:** Switching methods won't help. `temperature`, `top_p` and `top_k` were removed from all of these 1.x signatures, and passing one as a keyword argument is a `TypeError`:

- `messages.create()`, `messages.stream()`, `messages.parse()`
- the `beta.messages` counterparts of those three
- `beta.messages.tool_runner()`

The standard fix when coming from 0.x is to delete the arguments. An exception exists for code that visibly depends on the setting, still sends API version `2023-06-01`, and pins a model that accepts it, such as Claude Sonnet 4.6. Such a call can send the value with `extra_body={"temperature": 0.2}`, which is merged into the request JSON as-is.